The BWG Global Research plugin for Claude has three event tools and two schedule tools among its nine. The event tools are `bwg_register_event`, `bwg_cancel_event_registration` and `bwg_my_registered_events`. The schedule tools are `bwg_forward_schedule` and `bwg_forward_schedule_changes`. BWG's listing in the Claude Marketplace says that users can gain access to the upcoming research schedule and get added to upcoming forums, based on subscription entitlements.